"The token is saved, so why doesn't my agent use it?" asks a developer of a meeting-notes product built on Claude Managed Agents. She created a vault, added the bearer token for her calendar MCP server, and started a session without referring to the vault anywhere.

The missing step is attachment. A vault is a store of credentials that Anthropic manages on the developer's behalf, and it is connected to a session through the `vault_ids` parameter. The fix is to put the ID of the vault that holds the calendar token into the session's `vault_ids`.

If she has lost track of the ID, `GET /v1/vaults` lists her vaults, as does `client.beta.vaults.list` in the Python SDK. Managed Agents is a beta product; the SDK sets the `managed-agents-2026-04-01` beta header on session and vault calls by itself.